Planning for outages, a developer at a translation agency wants to know what translators will experience if the server that approves their Claude requests stays broken for an hour.

The agency runs Inference hooks, a Claude Enterprise feature that waits for an allow or deny verdict from the organization's AI security server. Sustained failures attributable to that server trip a circuit breaker. While the breaker is tripped, Anthropic no longer contacts the server, and this covers every kind of check: prompts, tool calls, and file checks (beta).

No verdicts arrive during that time, so the **Failure handling** setting decides every inspected request. With **Block the request** selected, the agency's users are blocked until the breaker resets. Depending on the setting, prompts and files either fail or go uninspected, so the developer should review **Failure handling** before an outage and tell the translators what it implies.